**Checklist: turning stub computer use handlers into real ones (Python)**

Stub handlers let you wire up Claude's computer use toolset, `computer_toolset_20260801`, on the Claude API before any screen is attached. A handler is the function that your application runs when Claude requests a member action such as `screenshot` or `left_click`. A stub set looks like this, where `PLACEHOLDER_PNG` is a fixed base64 string:

```python
def capture_screenshot() -> list[ImageBlockParam]:
    return [
        {
            "type": "image",
            "source": {
                "type": "base64",
                "media_type": "image/png",
                "data": PLACEHOLDER_PNG,
            },
        }
    ]


def click(coordinate=None):
    if coordinate is None:
        return "clicked at current cursor"
    x, y = coordinate
    return f"clicked at ({x}, {y})"


def type_text(text):
    return f"typed: {text}"
```

Work through these items before pointing the agent at a real task.

- [ ] **Provide a display.** This is the first implementation step. Either connect to a display that already exists or create a virtual one, usually with Xvfb (X Virtual Framebuffer) or something like it.
- [ ] **Swap out the placeholder.** A real executor captures the screen and puts that PNG in `data`. The surrounding shape stays the same: a list with one `image` block whose `source` has `type` set to `base64` and `media_type` set to `image/png`.
- [ ] **Keep both branches of `click`.** The `coordinate` input of `left_click` is optional. When it is missing, the click happens wherever the cursor already sits. When it is present, it unpacks into `x` and `y`.
- [ ] **Leave the two return types alone.** The screenshot handler gives back a list of content blocks, while the click and typing handlers give back short strings such as "typed: invoice". The `content` field of a `tool_result` takes either one directly, so no wrapper is needed to make them match.